**Q: My company is on Claude Enterprise, and a teammate sent me the Claude Platform instructions for MCP tunnels. Same thing, right? I assumed the feature was generally available everywhere.**

Neither assumption holds. On Claude Platform, MCP tunnels are a research preview, and you have to ask for access before you can try them. The request form is at https://claude.com/form/mcp-tunnels.

Claude Enterprise handles MCP tunnels through procedures of its own. It has separate steps for three jobs: tracking expiry dates, responding when a tunnel has been compromised, and removing a tunnel. If your tunnel lives in Claude Enterprise, follow the Claude Enterprise version of those tasks rather than the Claude Platform hardening, breach-response and teardown steps your teammate shared.